**Q: My Claude Managed Agents session went idle without finishing the job. How do I tell whether it was refused?**

Inspect the idle event. In Managed Agents, a refusal (a request declined by a safety classifier) ends the agent's turn, and the session then goes idle.

Two fields on that event carry the signal: `stop_reason` and `stop_details`. If either one has the type `refusal`, treat the turn as refused. Check both fields rather than only one, because a match on either is enough. The test differs slightly from the one for a Messages API response, where you compare `stop_reason` itself with `"refusal"`. On the Managed Agents idle event, you look at the type of each field.